Viktor, an architect, fears that files translated in parallel will each grow their own copy of the same utility. Amendment A2 to the run1-toml Translation Rulebook in anthropics/code-migration-kit-with-claude-code gave such helpers one home in the TypeScript port of toml 0.10.2.

Type-keyed dispatch dicts become a `Map` keyed by `_py_type` tags (`'str'`, `'bool'`, `'int'`, `'float'`, `'list'`) plus constructor refs for classes, with `_py_type` shared from `tz.ts`. The helper `_repr`, which emulates Python's `%r`, also lives in `tz.ts`; fan-out files import it and never re-derive it. `isTable()` is exported from `decoder.ts` and is true when `Object.getPrototypeOf(v)` is `Object.prototype` or `null`.

A2 also settled types with no analog. `Decimal` is dropped because the number path covers it, while the numpy and pathlib encoder subclasses are preserved as no-op shims with their original names.